**Q: Am I right that a Workspace can't combine Anthropic's human review with keeping safeguards data in our own storage? I want to check before calling the beta Workspaces API.**

Yes, that combination is refused. The beta Workspaces API on the Claude platform returns HTTP 400 with `error_code: "human_review_on_with_external_storage"` when a request would leave a Workspace with `inference_data_privacy.safeguards_storage` set to External Storage and `inference_data_privacy.human_review` enabled.

The reason is that Anthropic doesn't offer human review of data in a customer's own storage. The check concerns the state that the request would leave the Workspace in. The error's `details` object is `BetaHumanReviewOnWithExternalStorageErrorDetails`, which holds the same `error_code`.